Whether a move to adaptive thinking is reversible in the Claude API depends on one thing: the model must still accept `thinking.type` set to `"enabled"`, the value for extended thinking and its fixed `budget_tokens` budget. Claude Opus 4.6 and Claude Sonnet 4.6 meet that condition, so a return to the budget succeeds on them, even though the setting carries deprecated status there. Claude 4.7 and later models do not meet it. This Python SDK request with a restored budget works:

```python
client = anthropic.Anthropic()

response = client.messages.create(
    model="claude-sonnet-4-6",
    max_tokens=16000,
    thinking={"type": "enabled", "budget_tokens": 10000},
    messages=[{"role": "user", "content": "Which is larger, 7/12 or 0.58?"}],
)
```